A document conversion service appends every reply from Claude to the conversation history without looking at it. Once in a while, a conversion finishes and its outcome is delivered, but Claude asks to wait again and never tells the user. The history shows a blank reply just before the outcome.

With async tools on the Claude Messages API, a slow call is answered with `status: "running"` and its result is sent later. The response that ends Claude's turn during that time can be empty, meaning its `content` has no blocks. A loop that stores every response needs a check for this and should leave an empty response out of `messages`. The API accepts an empty response followed by the late result. However, Claude might then call `wait`, the tool for pausing until a result arrives, and not report the result.